The `anthropic-java-mcp` artifact, in group `com.anthropic`, adds client-side MCP helpers to a Java project. These functions convert between Model Context Protocol (MCP) types and Claude API types. The artifact is separate from the base `anthropic-java` dependency and is declared alongside it. It requires Java 17 or later, although the base SDK supports Java 8. In Maven, with both at version 3.27.0:

```xml
<dependency>
    <groupId>com.anthropic</groupId>
    <artifactId>anthropic-java</artifactId>
    <version>3.27.0</version>
</dependency>
<dependency>
    <groupId>com.anthropic</groupId>
    <artifactId>anthropic-java-mcp</artifactId>
    <version>3.27.0</version>
</dependency>
```